**My understanding is that the oncall-kit runner-infra example has you work through every first check before drawing a conclusion. Correct?**

That's mistaken. The fictional runner-infra triage reference in Anthropic's oncall-kit says to run its first checks in order and to stop when the timeline explains the symptom. The order is:

1. Scope by runner class, to see whether all classes or only one are affected.
2. Check for a provider stockout, meaning the cloud provider has run out of a machine type.
3. Build a timeline of runner-image updates, pool-size changes and scheduler deploys in the window.
4. Read one dead job's full log.

The sequence is fixed, but finishing all four steps is not required once the timeline accounts for what is happening.